Because the context window is precious, each line in a CLAUDE.md file has to earn its place. That reasoning leads to a single test for any addition to this project-memory file: will the information genuinely help future Claude sessions? If it will not, it stays out. This test is stated as the Core Principle of the CLAUDE.md Update Guidelines, which accompany the claude-md-improver skill in the CLAUDE.md Management plugin of Anthropic's claude-plugins-official repository.